**What the CARTO MCP Server lets Claude do**

The CARTO MCP Server is the Model Context Protocol (MCP) server described in CARTO's Claude marketplace listing. CARTO says that with it Claude can do four kinds of work: run spatial analyses, create and edit maps, build and run analytical workflows, and display interactive maps. Those interactive maps are shown directly in the conversation with Claude.